**How to work through the guided demo in the Agent SDK workshop**

The `01-guided-demo` exercise in Anthropic's `anthropics/agent-sdk-workshop` repository is written in Python. You will give one agent the same job, preparing a company briefing, on four separate runs. Between runs you change exactly one switch, and the agent improves at the job step by step.

1. **Start the demo.** Go to the root of the repository and run:

   ```
   ./workshop demo
   ```

2. **Read what the agent produced.** The output of each run is what you compare with the next one, so read it before you change anything.

3. **Flip the next switch.** Open `config.py`. It contains three boolean switches, which you turn on singly and in this order: `ENABLE_TOOLS`, then `ENABLE_SUBAGENTS`, then `ENABLE_MEMORY`. The demo's stretch goals are kept in that file as well.

4. **Repeat.** Run `./workshop demo` again from the repository root, read the new output, and return to `config.py` for the following switch. One run with nothing enabled plus one run after each of the three flips makes four runs in total.

Keep your edits inside `config.py`, because no other file in the demo is meant to be changed. That rule includes `agent.py`, the entry point of the program. You should still open `agent.py` and study its `build_options()` function, which is the central lesson of the exercise. Read that function closely and leave it as it is.